# FAQ for maintainers of a spring 2026 Anthropic Python SDK installation

**Our code still names Claude Opus 4. Has the SDK flagged it?**
Yes. The Anthropic Python SDK marked Claude Opus 4 and Claude Sonnet 4 as deprecated in version 0.95.0, released 2026-04-14.

**Would switching to Claude Opus 4.1 avoid a deprecated model?**
No. Version 0.106.0 marked Claude Opus 4.1 as deprecated on 2026-06-05.

**When did the client gain federation and OAuth?**
Workload Identity Federation, interactive OAuth and auth profiles all landed in 0.98.0 on 2026-05-04. Version 0.99.0 (2026-05-05) then let the OIDC federation token exchange target a workspace.

**Can request headers come from the environment?**
They can from 0.98.0 onward, which added support for setting headers via environment variables.

**Is there a client for Claude Platform on AWS?**
An AWS client for that platform was added in version 0.101.0, dated 2026-05-11.

**Which releases cover the dated code execution and web fetch tools?**
The `code_execution_20260120` tool became supported in 0.110.0 (2026-06-18). The 20260318 web fetch tool followed in 0.113.0 (2026-06-29). The digits in a tool's name do not give the date of SDK support.

**Do these additions require version 1.0.0?**
No. Every feature above shipped in a 0.x release, the latest being 0.113.0.

**What changes at 1.0.0?**
Released on 2026-08-20, it upgraded the client to httpx2 and was labeled a breaking release with some minor breaking changes. Review the migration guide in the anthropic-sdk-python repository before moving a project to 1.0.0 or later.